**Decision guide: will a custom Claude for Android widget do the job?**

A custom widget is one that Claude builds for your Android home screen when you ask in a chat or pick a template in Settings > Widgets. The feature is in beta on the Pro, Max, and Ultra plans and is unavailable in incognito chats. If all you want is a quick way to begin a conversation, the separate Claude widget that starts a new chat covers that. For anything else, run through these questions.

**Must it alert you?** Then it's a poor fit. Timers and reminders on a widget neither ring nor send a notification.

**How many apps does it draw on?** A widget can use one connected app, also called a connector. To combine content from several, use a scheduled task. A widget that uses a connector, Claude, or an outside website waits for you to tap "Allow" in the Claude app, and afterward it can use them with the app closed.

**Is the service off limits?** Widgets can't use:

- Most finance, health, or fitness apps. Such information can still arrive through a connector you add yourself, a website, an email, or text you type or share.
- Zapier, Square, or Amazon Selling Partner.
- Claude Docs, Claude Data, or the connector that starts Claude Code sessions. Google Sheets does work.
- Sites that need a key.

**Does it depend on where you are?** Your location isn't available to it, so name the city when you talk to Claude.

**Is it meant for other people?** Widgets can't be shared. Each person who wants one asks Claude for their own.